`variable` and `variable_group` are two resource names in Zoom Contact Center's granular OAuth scopes, and each has create, get, update and delete scopes. The Zoom plugin in Anthropic's knowledge-work-plugins repository lists `contact_center:write:variable:admin`, `contact_center:read:variable:admin`, `contact_center:update:variable:admin` and `contact_center:delete:variable:admin` for variables. Groups use `contact_center:write:variable_group:admin`, `contact_center:read:variable_group:admin`, `contact_center:update:variable_group:admin` and `contact_center:delete:variable_group:admin`. The list endpoints are separate, using `contact_center:read:list_variables:admin` and `contact_center:read:list_variable_groups:admin`.